`ChangeNotApplicable`, defined in `merchant_agent/changes.py`, is raised in the anthropics/commerce-agents merchant agent when a system does not support a given kind of change. The executor relays it, and the tool stays registered. Changes that were applied or discarded remain queryable and serve as the audit trail. Each one is stamped with the operator taken from `MerchantSessionContext.operator`, a value that a production host derives from its authentication.